After a week of analysis on the lab desktop, a neuroscientist opens Claude Science on her laptop with the same Claude account and finds none of those projects. She worries that they were lost.

They weren't. By design, the Claude Science desktop app keeps work on the computer where it's installed, so each computer starts with its own projects, and hers are still on the lab desktop. The data lives in a folder in the home directory: `~/.claude-science` on macOS and Linux, `%USERPROFILE%\.claude-science` on Windows. The desktop app has closed, with access ending December 16, 2026 (January 8, 2027 for Enterprise), and Claude Science is now in Claude. Saved work isn't deleted when access ends, and she can add it to Claude at claude.ai/move-claude-science.